**Questions and answers: small details of Claude Managed Agents memory code**

These answers concern the Python SDK and memory stores, the named containers for text files in which an agent keeps notes between sessions. Memory stores were part of the Claude Managed Agents public beta as of April 24, 2026, and the API may change before general availability.

*Is a memory store's `description` only a label for developers?*

No. Claude sees it. Each time the store is attached to a session, the `description` passed to `client.beta.memory_stores.create` is rendered into the agent's system prompt. Use it to state the store's purpose, for example: "Personal shopping preferences for a single customer: sizes, style, budget, favorite brands, and materials to avoid."

*A newer model has shipped. Should `agent_toolset_20260401` change along with it?*

It can stay as it is. The string identifies the built-in agent toolset in the API; it is not an alias for a model. The model is chosen separately, in the `model` argument of `client.beta.agents.create`.

*When should a loop over a session's event stream stop?*

On either of two event types. Stop at `session.status_idle` whatever the idle reason is, because a stop_reason you did not plan for, such as `requires_action`, could otherwise hang the loop. Stop also at `session.status_terminated`.

```python
for event in stream:
    if event.type == "session.status_idle":
        break
    elif event.type == "session.status_terminated":
        break
```

In this snippet, `stream` comes from `with client.beta.sessions.events.stream(session_id) as stream:`.

*Do I set the `anthropic-beta` header myself?*

Not with the Python SDK, which adds it to every method under `client.beta`.